`extraKnownMarketplaces`, the Claude Code settings key that registers missing plugin marketplaces, is one fix for machines where automatic registration of the official Anthropic marketplace was missed, such as those that have only run the VS Code extension. Add the marketplace to that key in the same `managed-settings.json` whose `strictKnownMarketplaces` allowlist permits it, and Claude Code registers it automatically. The other fix is to run this command:

```
claude plugin marketplace add anthropics/claude-plugins-official
```